To avoid letting Claude Tag respond in front of Slack guests by accident, check what your Terraform `settings` omits. An omitted guest setting isn't preserved by the Anthropic provider; the apply clears it, and the stored value can't be recovered. Losing a stored `restrict` this way can let Claude answer with a guest in the channel. Declare `guest_policy` in the channel or workspace resource to keep it. The Claude Tag API is in beta and serves Claude Enterprise organizations only.